**Q: "Trust bootstrap-delivered settings" looks different in Setup now. I want users to be asked, so what do I pick?**

Pick Ask each user. Claude Desktop v20.10192.0 (2026-12-29) changed "Trust bootstrap-delivered settings" in Setup for third-party (3P) deployments into a menu with three choices: Not set, Trust, and Ask each user.

Selecting the option was only the first of two steps. Administrators who wanted users to be asked had to pick Ask each user and then export the profile again. If you made your profile before this release and you want users to be asked, open Setup, choose Ask each user, and do a fresh export.